The `--capacity` flag on a Claude Code self-hosted runner controls how many sessions run in parallel for a single owner. It does not let one runner serve several owners at once, because each runner locks to one owner. Raising `--capacity` therefore doesn't reduce the number of runners a fleet needs for different people. The minimum replica count equals the number of users and Claude Tag agents you expect to be active concurrently. Self-hosted environments, which run Claude Code cloud sessions on runners inside your network, are in public beta on Team and Enterprise plans.